**If my client never updates the task budget, how does Claude know how many tokens are left? I want to keep my prompt cache working.**

The server tracks it. With task budgets (beta on the Messages API, header `task-budgets-2026-03-13`), a budget-countdown marker is injected server-side on each request, and a supported model such as Claude Opus 5.6 self-regulates against it. The marker itself does not match across requests.

To preserve caching, set the budget once on the initial request and don't mutate it client-side. Decrementing `task_budget.remaining` on each follow-up invalidates any cache prefix containing it.

One case needs `remaining`: when your own code compacts or rewrites the history. Update the figure only when you replace the history, and pass it on every request.